**Code review: porting a Claude token count from Amazon Bedrock to Claude Platform on AWS**

A teammate copied an Amazon Bedrock call to Claude's beta `count_tokens` endpoint, which counts a Message's tokens without creating it, and changed only the host name:

```bash
curl https://aws-external-anthropic.$AWS_REGION.api.aws/anthropic/v1/messages/count_tokens \
    -H 'Content-Type: application/json' \
    -H 'anthropic-version: 2026-10-21' \
    --aws-sigv4 "aws:amz:$AWS_REGION:bedrock-mantle" \
    --user "$AWS_ACCESS_KEY_ID:$AWS_SECRET_ACCESS_KEY" \
    -H "x-amz-security-token: $AWS_SESSION_TOKEN" \
    -d '{"messages": [{"content": "Hello, world", "role": "user"}],
         "model": "anthropic.claude-opus-5-5"}'
```

**Path.** The `/anthropic` segment belongs to the Bedrock URL. Claude Platform on AWS goes straight from the host to `/v1/messages/count_tokens`, so please remove it.

**Signing service.** Both platforms authenticate with AWS SigV4 request signing, but each has its own service name. `bedrock-mantle` identifies Amazon Bedrock, and Claude Platform on AWS signs with `aws-external-anthropic`.

**Workspace header.** A Claude Platform on AWS request sends `anthropic-workspace-id: $ANTHROPIC_AWS_WORKSPACE_ID`. The Bedrock request that this was copied from carries no such header, which explains why it is missing here.

**Model ID.** The `anthropic.` prefix is the Bedrock spelling. This platform uses plain `claude-opus-5-5`.

The `--user` key pair, the `x-amz-security-token` header and the two general headers can stay as they are. With the four changes applied, the request reads:

```bash
curl https://aws-external-anthropic.$AWS_REGION.api.aws/v1/messages/count_tokens \
    -H 'Content-Type: application/json' \
    -H 'anthropic-version: 2026-10-21' \
    --aws-sigv4 "aws:amz:$AWS_REGION:aws-external-anthropic" \
    --user "$AWS_ACCESS_KEY_ID:$AWS_SECRET_ACCESS_KEY" \
    -H "x-amz-security-token: $AWS_SESSION_TOKEN" \
    -H "anthropic-workspace-id: $ANTHROPIC_AWS_WORKSPACE_ID" \
    -d '{"messages": [{"content": "Hello, world", "role": "user"}],
         "model": "claude-opus-5-5"}'
```